**Returning to an earlier Claude Agent SDK V2 session**

Picking up a session that already exists, instead of creating a new one, requires that session's ID. With the Claude Agent SDK V2 Session API in TypeScript, the ID goes first and options such as `{ model: 'sonnet' }` go second, and the function that accepts them is `unstable_v2_resumeSession`. The hello-world-v2 example in anthropics/claude-agent-sdk-demos covers session persistence in its `resume` mode.

```typescript
await using session = unstable_v2_resumeSession(sessionId, { model: 'sonnet' });
```